**Reviewer comment on my Claude eval report: "cost at what basis?" What are they asking for?**

They want the pricing basis, the set of assumptions that converts token usage into money. It has three parts: which price sheet you used, whether the accounting is cache-adjusted or flat, and whether the prices are promotional or standard. The question is fair, because the reported cost of one unchanged run can differ severalfold from one basis to another. In a cost-reduction search for a Claude app, lock the basis and state it up front, before any results arrive, then price every configuration on it. A cost figure with no basis attached can't be compared with another figure, and a claimed saving might only reflect a change in accounting.